**Q: I'm excited about Claude Design and want to open it to the whole company tomorrow. Anything I really have to do beforehand?**

One step matters more than any other: ask an experienced designer to set up your organization's design system first. The design system is what keeps projects faithful to your brand, typography, color palette, and component patterns, and after it is in place, each project your team makes reflects the brand automatically.

People who start using Claude Design earlier still get designs that function, but the results are generic and won't look like your company's work. For Team and Enterprise rollouts, Anthropic therefore strongly recommends this order: finish the design system, then broaden access.